Batch processing owes its exclusion from zero data retention (ZDR) to the way it runs. Claude's Message Batches API does not answer a request on the spot. It creates a batch, works through the Messages requests asynchronously, and lets the developer poll for status and retrieve results once processing has ended. That pattern depends on the server storing the batch's data, which is retained for up to 29 days from batch creation. The ZDR note for the feature states the reason as "29-day retention; async storage required."